**My manager wants our triage agent to write a full structured report for each issue instead of a quick label. What will that do to cost?**

Expect a large increase. Anthropic tested this on a 20-issue triage job on Claude Sonnet 5 with prompt caching on. The long instruction asked for a memo with six headed sections: problem summary, evidence, duplicate check, recommended label, next steps, and confidence. It also said "Be thorough and explicit."

That memo used six times the output tokens of a two-line answer, and a run cost 2.8 times as much as one with a one-line answer. The figures are means of three runs at list prices. Ask for the memo where someone will read those sections, and use a compact format elsewhere.